The response parser in a car-wash loyalty app treats every field as mandatory, and it crashes on logins because the long-lived renewal credential and its expiry never arrive.

Those fields are conditional when signing in with Claude, which is in beta. The token response includes `refresh_token` only when the sign-in included the `offline_access` scope, which needs **Offline access** turned on in the app's **Permissions** tab first. `refresh_token_expires_in` gives the seconds until that refresh token expires, and it is absent whenever there is no refresh token.

`id_token` is conditional too: it comes back only when `scope` includes `openid`. No other field in the response identifies the person, so the loyalty app must request `openid` to know whose points to load. Requesting `openid offline_access` yields all three fields.